Hiring-screener, a skill in Anthropic's Small Business plugin, states in its onboarding reference that "Classification is not a guess." When it is genuinely unclear whether a role is employee or contractor, or exempt or non-exempt, the skill tells Claude to say so and point the business owner to their accountant or counsel. Its reasoning is that a wrong classification is a real liability and that the skill is not the place to decide it.